Some workflows on the Claude API call for tools to be invoked by the code of a running script. The script executes, and its code is what calls the tools. The Claude Platform feature that provides this model of tool invocation is programmatic tool calling, which also goes by the short form PTC.